A QA tester, Aiko, needs a realistic mock for a screen that shows who was invited to an Anthropic organization, with what role, and where the invitation stands. Her hand-made fixture stores the group identifiers as one comma-separated string, and she doubts that it matches the real shape.

The screen uses the Claude API's Get Invite endpoint, `GET /v1/organizations/invites/{invite_id}`, which retrieves an invite by ID. In the example response, `email` is `"user@example.com"`, `role` is `"admin"`, `status` is `"pending"`, and `rbac_group_ids` is an array of strings:

```json
{
  "email": "user@example.com",
  "rbac_group_ids": [
    "string"
  ],
  "role": "admin",
  "status": "pending"
}
```

Aiko copies these four fields from the full response into her fixture and replaces the comma-separated value with a JSON array.